**Channel memory and past threads in Claude Tag triage**

Channel memory, which holds what Claude Tag has saved for a Slack channel, is one of two things that its triage answers draw on. The other is the channel's own past threads. Together they make up what the channel has already settled. Routing improves over time too: as corrections land in channel memory, Claude Tag gets more accurate at sending requests to the right owner.